**I expected Managed Agents to lag behind the Messages API on preserved thinking models. Do I need two lists per platform?**

One list per platform is enough wherever both APIs are listed. Each platform that lists preserved thinking (the feature that determines which earlier thinking blocks Claude can use) for Managed Agents names the same models as it does for the Messages API.

On the Claude API and on Claude Models on Google Cloud (Anthropic managed), both APIs list nine models. On Claude Platform on AWS, both list seven, without Claude Mythos 5.2 and Claude Mythos 5.1. The other platforms, including Amazon Bedrock and Microsoft Foundry, list preserved thinking for the Messages API only.